**Q: Before I run the Claude commerce agents against anything, I want to confirm my understanding: they can't actually buy something or edit a live product page on their own, right?**

That's right. In the anthropics/commerce-agents repository, nothing places an order, charges a card or changes a live listing. On the shopping side, `checkout` renders the cart, and the host application is what completes the purchase. On the merchant side, every write is staged, meaning it is held as a proposed change until a person approves it. Keep in mind where the remaining responsibility sits: business rules, authorization and compliance belong to the deployment, so a business building on these agents has to supply those itself.